# Worked Example: Excluding Vendor Management from a Policy Diff

The `/policy-diff` skill, part of the regulatory-legal plugin in Anthropic's anthropics/claude-for-legal repository, compares a specific regulatory change with an indexed policy library to find the affected policies and the gap in each. This example follows what the skill instructs Claude to do when a user asks to leave vendor management out of the diff.

**First, Claude complies.** The user owns the scope, so a policy section, requirement or category can be excluded on request.

**Second, it flags the exclusion permanently.** A banner goes above the header and travels with every downstream artifact, with the excluded section filling the placeholder:

> ⚠️ SCOPE LIMITATION: Section [X] excluded at user request. This diff does not reflect the full policy. Gaps in the excluded area are NOT identified.

**Third, it warns `gap-surfacer`,** the skill that receives gaps from the diff: "This diff was scope-limited. Do not represent it as a complete compliance picture." Any gap tracker entry derived from the diff must carry the banner word for word.

**Fourth, it explains the consequence.** For this case the skill supplies the wording: "Excluding vendor management means the diff will show 'no policy addresses vendor management' — which is worse than showing the gap."

The skill gives a litigation reason for these steps. In discovery, a compliance artifact resting on an undisclosed scope exclusion looks like concealment. By the skill's account, the flag separates "we scoped the review" from "we hid the problem."